`CLAUDE_CODE_MAX_CONTEXT_TOKENS` gained wider reach in Claude Code 2.1.325. It now also sets the context window of model IDs that Claude Code doesn't recognize and that start with `claude-`. An example of such an ID is a gateway's `claude-sonnet-latest`.